**Listing session events in Managed Agents returns headers, then the body never finishes. Which client setting should I tune: keep-alive, pool size, timeout?**

None of them, because this shouldn't be treated as a client-configuration problem. In Claude Managed Agents, `GET /v1/sessions/{id}/events` is a plain paginated GET that returns immediately. A hang after the headers points to one of two likely causes.

First, check the path you actually requested. If it was `GET /v1/sessions/{id}/events/stream`, you opened the long-lived Server-Sent Events stream by mistake, and that connection is meant to stay open.

If the path is right, the likely cause is a server-side stall. Report it rather than adjusting client settings.